**Q: One of my MCP servers is slow to start, and it often comes online while Claude is halfway through a long task. Do I have to send another message before Claude notices the new tools?**

Not when tool search is enabled, which is the default in Claude Code. If a Model Context Protocol (MCP) server finishes connecting while Claude is working, Claude Code lists that server's tool names to Claude on its next request within the same turn.

Claude can then search for those tools and call them before your next message arrives. This behavior is tied to tool search, so don't assume it in a configuration that has tool search off, such as `ENABLE_TOOL_SEARCH=false`.